A refresh of a linked cloud account verifies the account again and links its new Claude Platform organization to yours. It is meant for the case where you set up Claude Models on Google Cloud (Anthropic managed) or Claude Platform on AWS after you linked the account. You can't undo the resulting link yourself, so check for reasons to wait first, as you would before linking an account.